**Starting a cloud session with no claude.ai sign-in**

Trying to start a Claude Code cloud session without being signed in to claude.ai produces an error. Before version 2.1.290, that error pointed at API-key authentication as the problem. On October 5, 2026, Claude Code 2.1.290 removed that attribution and had the message name what to use instead: the `/login` command, or `claude auth login`.